An MCP tunnel links Claude to an MCP server that runs within your private network. The defining property of this Claude Platform feature is the direction of the connection: it is outbound-only. As a result, no inbound ports are open on the network, and Claude can still be connected to the servers inside it.